A homeowners' association chatbot on the Claude API has a resident-editable tips file in the first message of its ongoing conversations. The developer wants that text out of any place where Claude reads it as an instruction and accepts losing past reasoning to get there.

Moving the file invalidates the conversation's earlier thinking, so the move is paired with a cleanup. The developer relocates the text to a `tool_result` block and deletes every earlier `thinking` and `redacted_thinking` block. The deletion happens once, and it happens between tool rounds.

It must also be a recorded strip, meaning it is deterministic and saved so that later requests leave the blocks out. An unrecorded strip re-sends refused blocks on the next turn and fails again each time. The alternative, keeping the opening message and `system` as last sent and appending new versions, preserves thinking but leaves the old text in its instruction position.